Highlight boxes in a retail shelf-audit app have drifted away from the products that they should frame. The app asks the model where each item sits in a photo, then converts the returned positions to the original picture with a scale factor built on the number 1,568. It was written for Claude Opus 4.1 and now calls Claude Opus 5.6.

The constant is out of date. Claude Opus 5.6 has automatic high-resolution image support, with limits of 2,576 pixels on the long edge and 4,784 visual tokens. Claude Opus 4.6, 4.5 and 4.1 were limited to 1,568 pixels and 1,568 visual tokens.

Code from any of those three models that rescales point or bounding-box coordinates has to use the higher limits, because the lower ones can give wrong coordinates. The developer should update both values in the scaling logic.